**Timeline of a retried Claude API call in Python**

First try, pause, second try, pause, third try: that is the longest sequence the Anthropic Python SDK runs by default for a request that keeps hitting a retryable error, such as a 5xx server error. It amounts to two retries and three attempts in all. Each pause has one of two origins. The SDK either applies a short exponential backoff or, when the response specifies a wait, holds off for the time given in the `retry-after` header.